Three days after a sales call, Devon, who sells managed IT support, sits down to type notes and can barely recall what the prospect said about money. The call was recorded, and he asks what can be recovered from it.

The crm-autopilot skill in Anthropic's small-business plugin calls the recorded sales call transcript its highest-value input. In standing mode, its scheduled sweep, it has Claude extract seven fields:

- Next step: what was agreed and by when, usually said in the last two minutes.
- Owner of the next step: the business owner or the customer.
- Budget signal: any number mentioned, even in passing.
- Timeline: dates, seasons, or phrases like "before the end of the quarter".
- Objection: what the customer pushed back on.
- Other people: anyone named who wasn't on the call.
- Competitor mentioned: who else the customer is talking to.

Resulting field updates are proposed to Devon.